Workspaces on Claude Models on Google Cloud (Anthropic managed) keep resources apart within a Google Cloud project, but they place no limit on who can read, use, or manage those resources. Identity and access management (IAM) roles there apply to the whole project. If an application assigns one workspace to each customer, keeping customers separate relies on that application sending the right workspace ID with its requests.